After someone books a product walkthrough on a scheduling startup's WordPress site, nothing consistent happens. Some prospects get a reply, and others wait. Dana, the first sales hire, wants a written plan for what goes out, who handles each request and when the emails should end.

The `wordpress-lead-follow-up-builder` skill drafts that plan. It belongs to WordPress Lead Generation & CRO - Automations.app, a plugin listed in the Claude marketplace, and it handles follow-up for WordPress inquiries, demos, quotes or downloads.

The draft covers three things, per the skill's description: a confirmation, sales routing, and consent-aware email sequences with defined stop rules. Those line up with Dana's questions about what is sent, who picks up the request and when a sequence ends. The skill also instructs Claude to verify the actual platform trigger.